Sending nothing new is how a paused turn gets going again on a Claude API message thread (beta). With the SDK thread helper in Python, where `thread` is the helper object:

```python
thread.send()
```

Go and C# use `Send()`, and Ruby uses `send_message()`. The helper continues from the paused response's `id` with `"messages": []` and, after a 404, replays the full conversation, including that response, in a new create request. A `user` message would be rejected at this point. The procedure is for `stop_reason: "pause_turn"` on requests that don't enable Resumable Messages (beta).